**Q: Before I add PDF Token Saver to Claude: it comes with two parts, one of which connects to an outside address, correct?**

Yes. The marketplace listing for the PDF Token Saver plugin shows two items under "What's included". The first is Pagespool for MarkItDown, and the listing says that it connects to `api.pagespool.com`. The second is named `pdf-token-saver`, and it carries a description of the PDF tasks it is for, such as summarizing a PDF link or answering a question about a PDF. Only the Pagespool for MarkItDown entry is shown with an address that it connects to. The lowercase, hyphenated `pdf-token-saver` is the name of one component, while PDF Token Saver is the name of the whole plugin.